"How much of the code an AI agent proposes actually gets accepted?" a finance director asks before approving a new engineering tool. One set of figures comes from Anthropic's case study on Firecrawl, a web data startup that uses Claude Tag, Anthropic's agent for team channels. A pull request is a proposed code change that people review before merging it. From late June 2026, Claude opened 773 pull requests for Firecrawl through Claude Tag, and as of November 5 the team had reviewed and merged 620 of them. That is about 80%, and it averages more than 30 merged changes a week. The case study says the pace was growing: in October alone, Claude opened 310 pull requests through Claude Tag and Firecrawl's team merged 252.